An online seller of hiking gear has several tools linked to Claude and asks for his weekly growth check. He expects a long wait and a permission prompt before any data is read.

Step 1 of the marketing-monday skill, in Anthropic's Small Business plugin, is designed to avoid both. It triggers the `growth-pulse` skill and pulls every connector in one parallel batch, on the reasoning that "a serial run is a wait nobody sits through twice." The step produces five views: channel trend, funnel conversion, campaign return, product performance, and sentiment. Each comes with a status, and anything missing is marked "n/a" rather than silently dropped. No approval gate applies here. He invoked the command, and the skill holds that reading data is not an approval-worthy action.